Claude Code cloud sessions are not available while a Claude Enterprise organization has the HIPAA configuration applied, whether they are started from Claude Code on the web, Claude Desktop or `claude --cloud`. The same holds for Claude Code in the Claude mobile app, Cowork in the cloud (which members start on the web or in the Claude mobile app), scheduled tasks that run in the cloud, and self-hosted environments, which run cloud sessions on the organization's own infrastructure. No setting turns these features on.